The termination clause of the GNU General Public License v3.0, section 8, confines the effect of a termination to the party whose rights end. Anyone who received copies or rights from that party under the License keeps their own license. The terminated party, unless permanently reinstated, does not qualify to receive new licenses for the same material under section 10, the clause that licenses downstream recipients automatically. This wording appears in THIRD_PARTY_NOTICES.md of the anthropics/skills repository, which carries the license text for FFmpeg 7.0.2.